# How to find out why @Claude gives no response in Slack

Claude Tag lets people work with Claude in Slack by mentioning `@Claude`. When a mention produces neither a reaction nor a reply, the cause can be anything from a missing app to a channel where the feature is off. Three checks separate these causes, and you should run them in this order.

**1. Confirm that the Claude app is installed in the workspace.** In any channel, begin typing `@Claude` and watch the autocomplete list. A Claude entry with an app badge means the app is there. When several Claude apps show up, ask your admin which one to use. An empty list, or a list with only a person named Claude, means the app isn't installed, and your admin has to set it up. Here the admin is the person who manages your organization's Claude account at claude.ai.

**2. Confirm that Claude is in the channel.** Enter this in the channel's own message box:

```
/invite @Claude
```

Don't send it as a thread reply, where Slack refuses it with "/invite is not supported in threads. Sorry!" The command has worked when Slack posts "Claude was added to #channel" or tells you that Claude "is already in this channel". If Slack instead says that you can't add apps to this channel, you are in a Slack Connect or guest-restricted channel, so try an internal channel.

**3. Confirm that Claude Tag is turned on for the channel.** With Claude invited, mention it once more. A reaction followed by a reply means that everything works. If Claude posts a notice saying that it isn't on yet or that it is disabled, the fix needs your admin.